**Does the Zoom plugin for Claude have any Android sample code for Contact Center?**

Yes. The partner-built Zoom plugin in the GitHub repository anthropics/knowledge-work-plugins has a Contact Center skill, and that skill includes an Android examples file at `partner-built/zoom-plugin/skills/contact-center/android/examples/service-patterns.md`. Titled "Android Service Patterns", it gives Kotlin code for four Zoom Contact Center patterns: chat, video, scheduled callback and cleanup. The first three show how to obtain a service from `ZoomCCInterface`, initialize it and bring up its interface with `fetchUI()`. The fourth, cleanup, shows how to release those services when `onDestroy()` runs.